Internet reachability decides the connection method for a Model Context Protocol (MCP) server. Once a server can be reached from the internet, Claude should connect to it directly. A Messages API app uses the Messages API MCP connector, an agent on Claude Managed Agents uses the Managed Agents MCP connector, and claude.ai uses a custom connector. None of these cases calls for an MCP tunnel, the path to a server in a private network that Claude Enterprise offers and Claude Platform has in research preview.